A grant writer for a conservation charity needed to cite supporting studies, and for a few key ones she also wanted to know who had funded them and where each author worked.

The OpenAlex connector for Claude returns two levels of detail. According to its marketplace listing, every result from the OpenAlex index comes with title, authors, venue, year, citation count, field-weighted citation impact, open-access link and abstract, "ready to cite." Full records go further: every author with affiliations and ORCID, plus funding, topics and citations by year. The grant writer can build her reference list from the ordinary results, then turn to the full records of her key studies for funding, affiliations and yearly citations.